**Q: My Claude plugin's README is two sentences plus a long block of example commands. Long enough for Anthropic's directory?**

Probably not. A plugin submitted to Anthropic's directory needs a `README.md` in the plugin folder with at least 40 words, and words inside code blocks don't count toward that minimum. However long your block of commands is, only the text outside it is counted, so check whether your two sentences reach 40 words on their own.

To fill it out, explain what the plugin does, how to use it, and what data it sends. Keep in mind that Claude Code's `claude plugin validate` command doesn't run the README check. It runs when you use **Validate** in the developer portal.